**Adding a tool with its full definition mid-conversation**

A developer may want a `tool_addition` block, the content block that adds a tool between turns, to hold a complete tool definition rather than a `tool_reference` to an entry in `tools[]`. That is possible in beta on four platforms: Microsoft Foundry, Claude Models on Google Cloud (Anthropic managed), Claude Platform on AWS and the Claude API. The model must support mid-conversation tool changes, as Claude Sonnet 5.6 does and Claude Sonnet 5 does not. The header that permits it, and also handles removals, is `inline-tools-2026-09-15`.